`FetchJWTSVID` is the SPIFFE Workload API call through which a workload fetches a JWT-SVID, a signed JSON Web Token holding its SPIFFE identity. The Workload API requires the caller to supply the `aud` claim at fetch time. For Workload Identity Federation with the Claude API, the audience passed to `FetchJWTSVID` is always `https://api.anthropic.com`. A workload that gets its tokens through spiffe-helper puts that value in the `jwt_audience` setting.